Mei-Ling oversees developer tools at a large manufacturer that pays Anthropic by invoice. A friend at a startup told her that volunteering Claude Code sessions to help improve Claude took a few clicks in Claude Console. In her own settings, Mei-Ling finds nothing of the kind.

The difference is the billing type. Her friend joined the Development Partner Program, Anthropic's voluntary program for sharing Claude Code sessions to improve its services, including model training. The self-serve "Join" button under Settings > Privacy controls is for accounts on prepaid billing. Organizations on invoice billing do not see the option in their settings. Mei-Ling's next step is to contact her Anthropic account executive to find out whether the manufacturer is eligible. An account on Anthropic's zero data retention agreement is not eligible.